An engineering lead wants developers prompted before Claude Desktop runs `curl`, without a prompt on every other shell command. Until now he set a policy on the whole `Bash` tool.

The managed key `builtinToolPolicy` handles the narrower case. Claude Desktop v1.37937.0 (2026-08-25) changed it to accept argument-scoped Claude Code permission rules as keys, in addition to bare tool names. He can use `Bash(curl *)` as a key with the value `ask`, or a rule such as `Edit(**/*.env)`. In that release `WebSearch` and `WebFetch` took the bare name only, and a key that is not a usable rule is dropped with a configuration error.

Timing matters. He should deploy argument-scoped entries only once the whole fleet is on v1.37937.0. An older build drops an argument-scoped `ask` entry as an unknown tool, so that tool runs without a prompt.